**Reconnect logic is done and duplicates are filtered. Where does the code that prints the Claude Managed Agents reply go, and what does it look like in Java?**

Put it just below the duplicate check in the live loop. Test `event.isAgentMessage()`, walk the message's content blocks, and print the text of each block that has some:

```java
for (var event : stream) {
    Optional<Map<String, JsonValue>> obj = event._json().orElseThrow().asObject();
    if (!seenEventIds.add(obj.orElseThrow().get("id").asStringOrThrow())) continue;
    if (event.isAgentMessage()) {
        event.asAgentMessage().content().forEach(block ->
            block.text().ifPresent(textBlock -> System.out.print(textBlock.text())));
    }
}
```

`seenEventIds` is the `HashSet<String>` filled from the session's past events, so a message already listed in history isn't printed here. The `ifPresent` call runs the print only for blocks holding text. Direct iteration of `stream`, opened with `streamStreaming(session.id())`, needs Java SDK 3.3.0+.